A graduate student is setting up Claude Code on a lab computer and keeps being told that permission is denied. The wording of the error shows which location needs attention.

If the message names a shell config file, the startup file that the shell reads, that file is the obstacle. It looks like `zsh: permission denied: /Users/you/.zshrc` in zsh or `bash: /home/you/.bashrc: Permission denied` in bash. The fix is to make the shell config file writable.

If the Claude Code install stops with `EACCES: permission denied`, the place to look is the install directory, and the fix is to correct that directory's permissions.

The student reads her terminal again, finds `EACCES: permission denied` with no mention of `.bashrc`, and goes to work on the install directory's permissions.